**Our university lab benchmarks against Claude Sonnet 4, and I'd assumed a dated model ID stays callable forever. A student says it's gone. Is there any route back?**

The student is right. Claude Sonnet 4 (`claude-sonnet-4-20250514`) was retired on June 15, 2026, and all Claude API requests to it began returning an error. For ordinary application traffic, Anthropic recommended upgrading to Claude Sonnet 4.6. Research use had a separate path: researchers could request ongoing access through the External Researcher Access Program, described at https://support.claude.com/en/articles/9125743-what-is-the-external-researcher-access-program. That program also covered Claude Opus 4 (`claude-opus-4-20250514`), which was retired on the same date.